# Timeline: one custom tool call from pause to execution (Managed Agents, C#)

Suppose an agent built on Claude Managed Agents (beta) has a custom tool named `restart_worker`. A custom tool is executed by the developer's C# process. An operator is at the terminal, watching the run.

**Step 1: the call arrives.** The stream yields a `BetaManagedAgentsAgentCustomToolUseEvent` with evaluated permission `"ask"`. Had it been `"allow"`, the client would run the tool at once. With `"deny"` it would do nothing, since the server itself answers denied calls. Any other value means that the tool stays unrun and the client throws.

**Step 2: the application decides.** `Approve` is a function the developer writes. It receives the tool's name and its input as an `IReadOnlyDictionary<string, JsonElement>`, and here it prompts the operator. It could apply a fixed rule instead. With no one watching, the answer is to deny, and allowing every paused call is never acceptable.

**Step 3: the answer is stored and sent.**

```csharp
// Dictionary<string, BetaManagedAgentsAgentCustomToolUseEvent> approved
bool allowed = Approve(call.Name, call.Input);
if (allowed) approved[call.ID] = call;
BetaManagedAgentsEventParams answer = new BetaManagedAgentsUserToolConfirmationEventParams
{
    ToolUseID = call.ID,
    Result = allowed ? "allow" : "deny",
};
await client.Beta.Sessions.Events.Send(session.ID, new() { Events = [answer] });
```

The worker has not been restarted yet.

**Step 4: an echo without a timestamp.** The server echoes confirmations as `BetaManagedAgentsUserToolConfirmationEvent`. If an echo has a null `ProcessedAt`, the client keeps waiting, because a confirmation that is only queued can still be dropped.

**Step 5: the processed echo.** Once `ProcessedAt` has a value and `Result` equals `"allow"`, the client removes the call from `approved` by `echo.ToolUseID` and runs `restart_worker`.